Why the peers were chosen, who trades at a premium or a discount, and what the median multiples are: these three points make up the written summary that accompanies a finished comps analysis. The analysis itself arrives separately as an Excel workbook in .xlsx format. Together, the spreadsheet and the summary are the two deliverables specified in the final step of the `/comps` command in Anthropic's GitHub repository anthropics/financial-services.